Dispatch desks at a ferry operator use ultrawide 3440×1440 monitors, and a developer wants an agent to update the sailing board in the desktop scheduling program. Her plan is to capture the full screen and pass each image along untouched.

Computer use, the Claude Platform capability for operating a desktop from screenshots, fits the job. On Claude Opus 4.8 it is not tied to one screen size: it works across resolutions, up to a maximum of 2576px / 3.75MP. Her raw capture is 3440 pixels wide and about 4.95 megapixels, which is over both numbers. She needs to shrink each screenshot, or run the agent on a smaller display, so that the images stay within 2576px / 3.75MP. Sending 1080p is a sensible first try, since it balanced performance and cost well in Anthropic's internal computer use testing.